A ceramics studio owner has started a Tumblr blog and finds the work piling up: drafting posts, picking tags, deciding what to reblog, and keeping a steady run of posts lined up. She already uses Claude and wonders whether a ready-made add-on covers this kind of work.

The Claude marketplace on claude.com lists a plugin called "Tumblr Posts Skills - Automations.app". According to its listing, it contains 14 practical Agent Skills for writing, formatting, tagging, planning and reviewing Tumblr posts, media, reblogs, community discussions and queue-ready editorial calendars. That description spans most of her chores, from the first draft to the publishing plan. Each skill has its own name and job; tumblr-blog-post-brief, for example, plans a post, and tumblr-editorial-calendar plans a publishing calendar.

To get the plugin, she opens its marketplace page and selects "Add to Claude", a link that opens in a new tab.